**Worked example: configuring usage credits on a seat-based Enterprise plan**

Priya is the Primary Owner of a Claude organization on a seat-based Enterprise plan, with staff on both Standard and Premium seats. She wants members to be able to continue past their seats' included limits, which is what usage credits allow.

She logs in and clicks "Enable" in Usage credits. A prompt asks for monthly spend limits and offers three scopes: the organization as a whole, a seat tier, or individual members.

Priya wants one rule for everyone on the same kind of seat, so she uses seat-tier limits. These are offered only on seat-based Enterprise plans, and each applies to all users in its tier. She opens the "By group" tab, which lists Standard seats and Premium seats. Beside the Standard seats limit she clicks "...", then "Edit limit", selects "Set dollar amount", types a figure and saves with "Set limit". For Premium seats she repeats the steps but clicks "Unlimited", which removes the limit for that seat type.

Two weeks later, the daily email of outstanding requests, which goes to Admins and above, shows that members have asked for more usage. In Organization settings > Usage she clicks "Review requests". The modal lists each requester with their current seat and the time they asked.

Before approving, she consults the MTD Spend column in Spend limits by user, which lets owners follow members' usage patterns and improve seat assignments. She then returns to the modal and clicks "Increase limit" next to each request she accepts.